**My Admin API call set `human_review` to `disabled` and came back fine. Does that mean Anthropic's reviewers are out of the loop from this second?**

Not necessarily. When you attach a customer-owned bucket to a workspace under Enterprise Frontier Safeguards (EFS, in beta) through the Admin API, switching Anthropic Human Review off can take up to 2 hours. A successful response doesn't tell you it has finished.

Verify it in the Claude Console. Open the Workspaces page, select the workspace, and look at **Case review by** in its side panel. It should read **My organization**, meaning your own team reviews Safety Cases. If it shows anything else, contact your Anthropic account team before you route real traffic to that workspace.